Beatriz's company reaches Google services through a Private Service Connect endpoint that carries an internal DNS name. She adds that name to the self-hosted Agent Proxy's secrets file so Claude Code sessions can use Cloud Storage, and the proxy refuses the calls.

Her entry uses `identity: gcp_access_token`, which makes the proxy create an access token as its own Google Cloud identity and add it to requests. Such an entry should list only Google's API hosts, because the proxy refuses calls to other hosts. A Private Service Connect endpoint under a DNS name of her own isn't a Google API host.

She lists Google's host instead, then restarts the proxy:

```yaml
gcp-access:
  identity: gcp_access_token
  allowed_hosts: [storage.googleapis.com]
```